**Q: My primary outcome is a measured value, something like change in blood pressure. What assumptions does the clinical-trial-protocol skill list when it explains the sample size?**

That is a continuous endpoint; the skill's own example is "Mean change from baseline in systolic blood pressure at 6 months". For this type, the clinical-trial-protocol skill in Anthropic's anthropics/healthcare repository has Section 9.2 state the expected mean difference between groups, based on 2-3 similar trials, and the common standard deviation, also supported by similar trials. The statistical test is a two-sample t-test or ANCOVA adjusting for baseline. Two-sided alpha is typically 0.05 and power typically 0.80 (80%). Allocation is 1:1 unless another ratio is specified. The text then gives the calculated sample size per arm and in total.